A team lead at an investment firm has specialists who spend their days resetting passwords and finding account statements, and the queue swells at certain times of year. He wants to know whether a comparable firm freed its people from that work.

Anthropic's case study on Intercom describes Fundrise, a real estate investment platform. Within three months of implementing Fin, Intercom's Claude-powered AI support agent, Fundrise automated over 50% of its total support volume while maintaining a 95% response accuracy rate. During seasonal support spikes, Fin helped reduce its case volume by nearly 50% year-over-year.

With routine inquiries handled by Fin, Fundrise's Investor Relations team could focus on complex investment strategy questions rather than password resets or account statement queries.